A consultant builds token-spend dashboards for three clients. One reaches Claude directly, one through AWS and one through Google Cloud. She expected to keep three separate lists of version headers and is looking for what she can share.

All three dashboards can draw on Get Token Usage By Dimension, the beta endpoint at `GET /v1/organizations/analytics/usage`. The example requests for the Claude API, Claude Platform on AWS and Google Cloud (Anthropic managed) carry the same two headers:

```
anthropic-version: 2026-10-21
anthropic-beta: analytics-usage-cost-2026-08-24
```

She can define this pair once and attach it to every request. The parts that vary by platform are the base URL and the authentication: a Bearer API key on the Claude API, AWS SigV4 signing plus an `anthropic-workspace-id` header on AWS, and a gcloud access token on Google Cloud. Organizations with HIPAA readiness enabled cannot use the endpoint.